**Q: I'm new to Anthropic's Terraform provider. What does `anthropic_telemetry_destination` actually read?**

It is a data source that reads an OpenTelemetry destination, meaning a place that Anthropic's API delivers trace spans to. The destination is made up of four things: an OTLP/HTTP endpoint, the request headers sent with every delivery to that endpoint, what the exported spans contain, and which workspaces it covers. The data source comes with the provider published as `anthropics/anthropic`, the only official source address. That provider is in public beta, so Anthropic warns that there may be breaking changes that require updates to your configuration.